"What can I actually type to get started?" asked Dana, a new coordinator at an advertising agency, on her first morning with the team's Claude setup. She wanted a short list of shortcuts to pin beside her screen.

Her team uses Anthropic's Marketing plugin from the anthropics/knowledge-work-plugins repository. It provides seven slash commands, each typed with a leading slash and tied to one marketing task:

- `/draft-content` for writing pieces such as blog posts and press releases
- `/campaign-plan` for a full campaign brief
- `/brand-review` for checking content against the brand's voice
- `/competitive-brief` for comparing competitors' positioning and messaging
- `/performance-report` for a report on marketing metrics and trends
- `/seo-audit` for a comprehensive SEO audit
- `/email-sequence` for multi-email sequences

Dana picks the command whose name matches the deliverable. For her first assignment, a press release, that is `/draft-content`.